**How to Give Claude Tag More Independence, One Step at a Time**

Claude Tag works in your team's channels and threads under an account of its own, and it can use the tools your team has connected in a channel. The recommended approach is to extend trust gradually, for one kind of task at a time.

1. **Choose one kind of task.** Pick real work with an end result, something you would otherwise handle yourself or pass to a teammate. Sorting the week's customer questions into themes is one example.

2. **Ask where you would ask a person.** Put the request in the channel or thread where a colleague would receive it.

3. **Set up ways to check the work.** Both sides need them. Give Claude a means of checking its own output, such as a count of questions that the themes should add up to, and give yourself one too, such as reading a sample of the sorted questions.

4. **Correct it as it works.** Treat Claude Tag as you would a colleague and point out errors while the job is under way.

5. **Wait for reliability.** Move on only when the results on this kind of task are reliably good.

6. **Let it do more on its own.** At that point Claude Tag can be allowed to:
   - reply without being tagged,
   - repeat tasks on a schedule,
   - look after something ongoing.

The judgment in step 5 is about one kind of task. For a different kind of work, such as drafting announcements, go through the steps again and check those results before widening what Claude does unprompted.